The onboarding spreadsheet for a property-maintenance app has two empty columns: which landlords can be signed up under the new plan, and how many user profiles to set up. The developer intends to launch first and fill them in afterward.

On Claude Platform, the order runs the other way. Before serving end customers (your own customers) with Enterprise Frontier Safeguards (EFS) or, on certain models, zero data retention (ZDR), classify the offering as promptable or non-promptable. Promptable means end customers give Claude open-ended instructions and get open-ended output; non-promptable means the product reliably limits the instructions, the output, or both. The classification sets which end customers you can serve and how many user profiles you need, so both columns depend on it. For EFS, the requirements for promptable and non-promptable offerings give the rules.